Hana, who maintains an internal help bot for an IT department, got her first machine-written test input. It is plausible, but her real help articles use numbered lines and her colleagues write more tersely.

The Claude Cookbook recipe "Generate synthetic test data for your prompt template" (Python, Claude API) offers two ways forward after the first case. She can generate more test cases, or she can edit the planning text, the notes Claude wrote in `<planning>` tags about what realistic inputs look like. Suggested edits include asking for numbered lines, making the documents longer and more detailed, or making the customer query more or less formal.

Since her problem is format and tone, Hana edits `planning_text` and passes it back:

```python
USER_EXAMPLES = []
result = get_test_data(prompt_template, USER_EXAMPLES, planning_text)
```

The helper `get_test_data` appends her plan to the prompt and tells Claude to follow it instead of writing a new one.